How do you know which message is Claude's answer after a chain of tool calls? On the beta tool runner in the Claude API SDKs, keep whichever message arrived last: iteration finishes when Claude stops calling tools. The idea that a runner hides the final turn is mistaken, since it makes that turn simpler to spot than hand-written loop code does. When the intermediate messages are of no interest, most SDKs (not all) provide a one-shot form, such as `runner.until_done()`, `runner.runUntilDone()` or `RunToCompletion()`.